A 2026 NVIDIA survey, which Anthropic cites in its guide "Claude for the financial industry," reported on AI adoption among financial services firms. It found that 61% of those firms were using or assessing generative AI. The same survey had 89% reporting that AI had increased revenue while lowering costs.